An online cooking school's PHP backend converts lesson transcripts into quiz JSON. The developer set the output limit just above the length of a finished quiz, and some Claude Sonnet 5.6 responses now run out of room.

With structured outputs and strict tool use on Claude Sonnet 5.6, a response can use more output tokens than it returns, so a limit sized to the visible JSON is too tight. Thinking counts toward the limit as well.

Allow about twice the output that you expect, with thinking included in the estimate. If the quiz and its thinking together should take around 3,000 tokens, set the limit to about 6,000.

The Messages API parameter is `max_tokens`. The PHP and Java SDKs call it `maxTokens`, and the C# and Go SDKs call it `MaxTokens`.